**Eighteen on the Claude API, seventeen on two clouds**

The Claude API offers adaptive thinking (reasoning whose presence and length Claude chooses per request) on 18 models through the Messages API. Microsoft Foundry (hosted on Anthropic) and Claude Models on Google Cloud (Google managed) each offer it on 17. The model that accounts for the gap is Claude Mythos Preview. It is also not among the seven adaptive thinking models of Microsoft Foundry (hosted on Azure), so a prototype that pairs it with adaptive thinking has no listed support on any of those three platforms.